**Code execution in the Messages API: where the work happens**

Code execution is a tool in Anthropic's Messages API that lets Claude answer a question by writing and running a program. Claude receives a container, a place to run code that lives on Anthropic's side. Claude writes Python, runs it in the container, reads what the code prints, and bases its answer on that printed output.

The tool belongs to a category called server tools, which are tools that run on Anthropic's infrastructure. That location settles how much a developer has to build. There is no handler to write for code execution, because the developer's program is not the thing that runs Claude's Python. For the same reason, the developer's code sends no `tool_result` back to the API.

The location also settles which files Claude's code can reach. A container on Anthropic's side starts without the files that sit on the developer's own machine. A spreadsheet export saved on a laptop is not in the container, so the developer has to put it there before Claude's Python can open it.

The response reflects the order of the work. The commands that Claude ran come first, and Claude's answer follows them. A developer who reads a code execution response from the top therefore meets the commands before reaching the conclusion, and should look past those commands to find the answer.